"Light features with hard-to-prove value used to get stuck in the backlog. Now they have a way out." The remark came after a stalled request for 753 document support reached production about two days after Claude was tagged in Slack through Claude Tag. By the same account, work that had previously needed weeks or months took only a Slack conversation. The speaker was Piers MacDonald, CTO at Orderful, a platform that connects companies with their trading partners.